**A reply block with no text to show**

Sofia's chat window for a tutoring service joins the pieces of each agent reply into one string. Her renderer assumes that every piece is text, and one day it fails on a piece that is not.

In Claude Managed Agents (beta), the agent's responses are `agent.message` events, which she can list with:

```
GET /v1/sessions/{session_id}/events?types[]=agent.message
```

The event's `content` is an array that can hold two kinds of block. A `BetaManagedAgentsTextBlock` is regular text. A `BetaManagedAgentsRedactedBlock` is a placeholder standing in for content withheld by Anthropic model policy. The event also has an `id` and a `processed_at` timestamp for when the response was generated.

Sofia's renderer should handle both kinds, displaying text blocks as usual and showing her own "content withheld" note where a redacted block sits.